**How your AWS region shapes Claude Code's default model IDs on Amazon Bedrock**

In an `ap-*` region, Claude Code favors model IDs that start with `apac.`, while `eu-*` regions point it to `eu.` and `us-*` regions to `us.`. AWS GovCloud regions, named `us-gov-*`, map to `us-gov.`, and any region outside these patterns maps to `global.`. This mapping concerns the built-in default models on the Invoke API and expresses what Claude Code prefers, with no guarantee attached. The leading strings are called cross-region inference profile prefixes.